Door codes for a self-storage facility can be reset by a Go program whenever the facility's agent requests it, and the first draft resets them the moment a request shows up. In Claude Managed Agents this is a custom tool, one that the client application runs. Each call arrives as an `agent.custom_tool_use` event, and the client checks its `evaluated_permission` before doing anything else.

With `ask`, the call is confirmed first, and the reset runs only after that. With `deny`, the program leaves the door code alone and sends no result for the call, not even a message explaining the refusal.

The Anthropic Go SDK's Session Tool Runner, created by `client.Beta.Sessions.Events.NewToolRunner`, can run allowed calls and send their results. It sends no confirmations, so the application's event loop still handles `ask`. The latest SDK should be used, because an older runner can run a denied call.